Two teammates compare notes on a pull request. Farid's Claude Code reported `Invalid URL` when Claude tried to fetch `http://localhost:3000`, and he spent ten minutes hunting for a typo. Ingrid tried the same address and got a clear sentence about hostnames without a dot.

Their versions differ. Before Claude Code v2.1.268, the WebFetch tool gave a generic `Invalid URL` error for URLs whose hostname has no dot, such as `localhost`. Farid is on one of those earlier versions, and his URL was spelled correctly. From v2.1.268, the refusal reads:

```text
WebFetch cannot fetch localhost or other hostnames without a dot. To reach a local server, use Bash with curl instead.
```

Since the old error names no alternative, Farid asks Claude to request the page with `curl` through the Bash tool, which can reach local and intranet servers.